**Decision guide: which Claude Code Analytics API field answers your question?**

Managers ask different things about Claude Code adoption, and each question maps to one part of a record from the Claude Code Analytics API. This Admin API endpoint, `/v1/organizations/usage_report/claude_code`, returns daily aggregated metrics. It is available on the Claude API; on Claude Platform on AWS, use the **Usage** page in the Claude Console instead.

| Question | Read this field |
| --- | --- |
| How often do people start Claude Code? | `core_metrics.num_sessions`, the distinct sessions that the user or API key initiated |
| How much code does it change? | `core_metrics.lines_of_code.added` and `.removed`, totaled across all files |
| Does the work reach git? | `core_metrics.commits_by_claude_code` and `core_metrics.pull_requests_by_claude_code` |
| Do developers keep its proposals? | `accepted` and `rejected` under each tool in `tool_actions` |
| Where does it run? | `terminal_type` and `is_remote` |
| Which models do the work? | The `model` and `tokens` of each `model_breakdown` entry |

Three of these rows need more detail.

The commit and pull request fields count git commits created through Claude Code's commit functionality and pull requests created through its PR functionality.

`tool_actions` covers four tools: `edit_tool` for Edit, `multi_edit_tool` for MultiEdit, `write_tool` for Write and `notebook_edit_tool` for NotebookEdit. A question about notebook work therefore goes to `notebook_edit_tool`.

For location, `terminal_type` names the terminal or environment, with values such as `vscode`, `iTerm.app` or `tmux`. The separate boolean `is_remote` is `true` when the usage came from remote Claude Code sessions and `false` when it came from local ones.

Each `model_breakdown` entry describes one Claude model that was used. Its `tokens` object splits into `input`, `output`, `cache_read` and `cache_creation`, and an `estimated_cost` object sits beside it.